# Design note: moving an expense agent to Programmatic Tool Calling

**Context.** The agent calls three tools through the Claude API: `get_team_members`, `get_expenses` and `get_custom_budget`. Later calls depend on earlier ones, since expenses are fetched per team member and custom budgets are checked for people above the standard limit. Traditional tool calling turns that chain into sequential round trips through the model, and latency accumulates with each one.

**Approach.** Programmatic Tool Calling (PTC), available through the beta messages API, has Claude write code that works through large datasets in the code execution environment. Identifiers in this note come from the Claude Cookbook tutorial of November 24, 2025.

**Who may call a tool.** The `allowed_callers` field on a tool definition controls this. Where a tool should be available to the model as well as to code, both callers are listed:

```python
tool["allowed_callers"] = ["direct", "code_execution_20250825"]
```

Only tools that are safe for programmatic or repeated execution are opted in.

**Who sees the results.** The application's job is the same for both callers: run the tool and send the result back via the Claude API. Visibility differs, though. The model sees a result only when the invocation was `direct`. A result for a `code_execution_20250825` call reaches the code execution container and nothing else, so the design cannot assume that the model has read it.

**State.** This agent loops over several requests, which makes it a stateful workflow. It therefore passes the code execution container's ID along with later requests, using `extra_body={"container": container_id}` in the Anthropic Python SDK. A single-turn workflow would have no need to send the ID.